A backend developer named Tomás is debugging a scheduling agent that runs on Amazon Bedrock. A colleague has sent him the ID of one saved version in the agent's memory store, and he wants to fetch that single version without going through the whole collection.

Retrieve a Memory Version is the operation he needs in the beta Claude API reference for Amazon Bedrock. It uses the GET method and takes two IDs in its path:

```
GET /anthropic/v1/memory_stores/{memory_store_id}/memory_versions/{memory_version_id}
```

Tomás fills `{memory_store_id}` with the ID of the store and `{memory_version_id}` with the ID his colleague sent. The path is the same as the one for List Memory Versions with the version's ID added as a final segment. Both operations use GET, so that last segment is what separates retrieving one version from listing them.